Worried that conversations vanish when a run ends, the developer of a museum's audio-tour writer scrambles to copy each one into a text file before the agent goes quiet. The agent runs on Claude Managed Agents (beta) in a self-hosted sandbox.

The rush is unnecessary. Managed Agents sessions are stateful resources, and a session's transcript persists until you delete it. What disappears at the end is something else: the local memory store directories, which the worker removes when it finishes with the session. If the museum no longer wants a transcript, deleting it is the developer's job.

The data-handling status of Managed Agents applies to three endpoints: `/v1/agents`, `/v1/sessions` and `/v1/environments`. That status is not HIPAA eligible, and not eligible for zero data retention (ZDR) except for self-hosted Managed Agents under Legacy ZDR.